**PHP and Ruby install commands for Anthropic SDK tracing**

`anthropic-ai/sdk` (PHP) and the `anthropic` gem (Ruby) each come with a detail to watch when installing them for OpenTelemetry tracing. The PHP package is required alongside Guzzle 7 in a single Composer command:

```bash
composer require "anthropic-ai/sdk" "guzzlehttp/guzzle:^7"
```

For the Ruby gem, the contents of the `Gemfile` decide the command. Run `bundle update anthropic` if `anthropic` is listed there, and `bundle add anthropic` if it is absent.